A 200 MB request fits within the first-party Claude API's size limits for the Batch API (256 MB) and the Files API (500 MB). The same size is too big for the Messages API and for the Token Counting API, each of which stops at 128 MB. These maximums are the ones that the first-party API enforces. There, Cloudflare rejects anything over the limit before it reaches the API servers, and the caller receives HTTP status 413 with the error type `request_too_large`.